Files API uploads on Claude Platform are not tied to an end user, a conversation or a session. Access follows the workspace: any API key with access to a workspace can access any file uploaded to it. Two duties fall to the application as a result. It keeps its own mapping between users and their files, and it treats each file ID (the `file_id` returned at upload) as a server-side reference rather than a value that end users supply.